The Epiq Access plugin for Claude connects to project and support request metrics held in the Epiq Access platform, and its Claude marketplace listing says that this connection enhances decision-making. The listing also states that users can identify data quickly by asking natural language questions, meaning questions in ordinary wording, without navigating the platform. One example that it gives is "What apps do I have access to?"